Sealed Safety Data is the Enterprise Frontier Safeguards (EFS) term for encrypted copies of prompts and responses. When a company offers EFS to the customers it serves Claude to, a capability in beta, each customer's Sealed Safety Data is delivered to a storage bucket along with related metadata. That bucket is held either by the company or by the customer.